**Briefing: authentication risk in API integrations**

Authentication runs through Anthropic's article "How to integrate APIs seamlessly" (October 27, 2025) as a source of failure and as a task for Claude.

**The risk.** Of the three common failures the article names, expired tokens come first. They lapse during critical workflows and set off 401 authentication errors that cascade across services. The other two are rate limits that throttle silently and cause downstream timeouts, and third-party schema changes that arrive with no warning.

**Why documentation is not enough.** Trusting the documentation's optimistic picture works for simple integrations with forgiving APIs, the article says. Production is where undocumented behavior appears, such as an authentication header expiring mid-request, limits varying by endpoint, or webhook retries landing out of order.

**Planning step.** Before coding, the article advises asking Claude.ai, the web interface, which scenarios cause authentication failures, timeouts or rate limiting. Its sample questions include "Why might OAuth tokens expire during multi-step checkout flows?" and "What could break with this payment API during high traffic?" For the second, the article says Claude outlines token expiration windows, connection pooling limits and idempotency requirements as common culprits.

**Implementation step.** Claude Code, the terminal tool, is described as handling OAuth2, JWT (JSON Web Token) validation and API key rotation with no credentials hardcoded. Example prompts are "Create rotating API key system for Twilio with monitoring" and "Implement JWT validation for microservices". The article adds that Claude Code can suggest designs built on environment variables that match how the team already manages secrets.